**My Go request to Claude Sonnet 5.6 has no thinking configuration at all. Does that mean it answers without reasoning?**

No. Thinking, Claude's internal reasoning before the answer, is always on for Claude Opus 5.6, Claude Sonnet 5.6 and Claude Opus 5.5. With the Anthropic Go SDK you can leave `Thinking` unset in `anthropic.MessageNewParams`, and that is equivalent to sending the adaptive union (`anthropic.ThinkingConfigParamUnion` with `OfAdaptive` set), in which Claude decides dynamically when and how much to think.

```go
params := anthropic.MessageNewParams{
    Model:     "claude-sonnet-5-6",
    MaxTokens: 16000,
    Messages: []anthropic.MessageParam{
        anthropic.NewUserMessage(anthropic.NewTextBlock("How many r's in strawberry?")),
    },
}
```

This request runs with thinking on even though the field never appears. To change how deeply these three models reason, set `Effort` under `OutputConfig`.